To keep track of which bulk answer belongs to which dog, a pet-adoption site has been asking Claude to repeat the animal's database number at the top of every profile it writes, then stripping the number out afterwards.

The Message Batches API, Claude Platform's asynchronous bulk interface, has a proper place for that label. In the Anthropic Python SDK, every entry in the `requests` list is a `Request` with two fields: `custom_id`, a label the caller chooses, and `params`, the Messages API parameters for that one request.

```python
from anthropic.types.message_create_params import MessageCreateParamsNonStreaming
from anthropic.types.messages.batch_create_params import Request

entry = Request(
    custom_id="dog-4812",
    params=MessageCreateParamsNonStreaming(
        model="claude-opus-5-6",
        max_tokens=16000,
        messages=[{"role": "user", "content": "Write an adoption profile for a calm senior beagle"}]
    )
)
```

`Request` is imported from `anthropic.types.messages.batch_create_params`. The label returns with the result as `custom_id`, so the prompt no longer has to carry the number.